**Telling the user what a Managed Agents session is doing**

Whether a turn is retrying or dead can be read from `session.error` on a Claude Managed Agents event stream. Working state and token stats come from the `span.model_request_*` events, and the start of thinking feeds an activity line. When one agent has messaged another, `agent.thread_message_sent` is the cue to show "waiting on Plan reviewer..." until the reviewer's reply arrives. This mapping from events to UI status is the one used by Anthropic's road trip planner quickstart, `managed-agents/roadtrip-planner`.